A marketing agency's campaign assistant failed to log in to Asana at the start of a working session. The developer wants to know whether that first failure is final or whether the login will be attempted again, before he writes code that discards the session.

The assistant runs on Claude Managed Agents and reaches Asana through an MCP (Model Context Protocol) server, using a credential held in a vault, the platform's credential store. When that credential is invalid, the session still exists and a `session.error` event reports the MCP auth failure. The failure isn't the last attempt. Authentication is retried the next time the session moves from idle to running, which is the `session.status_idle` -> `session.status_running` transition. After seeing the error, he should look to that transition as the point where the Asana connection authenticates again.